`@olaservo/mcp-server-everything-sep834@1.1.0-sep834.1` is an npm build of the Model Context Protocol (MCP) `everything` server, to which three demo tools were added to demonstrate SEP-2106, the proposal created on 2026-01-06 (now Final) that loosened tool schemas to better support JSON Schema 2020-12. The tools are `get-weather-forecast`, which returns a raw array of hourly forecasts, `find-by-id-or-name`, which accepts `id` or `name`, and `get-count`, which returns a raw number. The code is on the branch `olaservo/servers@sep-834-json-schema-2020-12`.